The first survey summary that Owen got back was reasonable, but it didn't read like the reports his university's HR office normally circulates. He also couldn't tell which parts deserved the closest check, and he has twenty minutes to review it.

Two habits improve an engagement survey draft in Claude Cowork. The first is to supply an example. Owen drops a past brief he likes into the working folder, the folder on his machine that Claude reads from and writes to, and Claude matches its structure and voice.

The second is to ask for uncertainty to be marked. He adds this to his prompt:

```
flag anything you're not confident about
```

The flags show him where to look first when he reviews the draft, so his twenty minutes start with the points Claude was unsure of.